**How to set up CLI sign-in for the Claude API on your own computer**

When you write and run code on your own machine, authenticate to the Claude API by signing in with `ant`, the command-line tool for Claude Platform. Requests then go out as you, limited to one workspace.

**1. Install `ant`.** The install script works on macOS, Linux and Windows Subsystem for Linux (WSL):

```bash
curl -fsSL https://platform.claude.com/install/ant.sh | sh
```

Homebrew is an alternative on macOS:

```bash
brew install anthropics/tap/ant
```

To build from source, you need Go 1.26.11 or later:

```bash
go install github.com/anthropics/anthropic-cli/v2/cmd/ant@latest
```

Go puts the binary in `$(go env GOPATH)/bin`. If that directory is missing from your `PATH`, add it:

```bash
export PATH="$PATH:$(go env GOPATH)/bin"
```

**2. Sign in.**

```bash
ant auth login
```

A browser window opens. On your first sign-in, pick an organization if you are a member of more than one, and then pick a workspace. The CLI saves an access token for that workspace on your computer.

**3. Run your code.** Neither the Claude SDKs nor `ant` needs to be told where the token is, because both locate it themselves. Construct the SDK client with no arguments and it uses the saved token. Java differs slightly: there you build the client with `fromEnv()`.